**Writing test fixtures for a port to the Usage and Cost Analytics API. Which "empty" values should I expect to flip?**

Three change relative to the legacy Usage and Cost API. The default workspace, formerly `workspace_id: null`, now shows its real `workspace_id`. Usage with no inference geo has `inference_geo: null` in place of `"not_available"`, and usage with no tier has `service_tier: null` in place of `"standard"`.

Filtering keeps one old spelling: `inference_geos[]=not_available` still selects the rows that lack an inference geo.

The workspace change doesn't apply to Claude Enterprise integrations that use an Analytics API key. For them the beta API returns `null` for both `workspace_id` and `api_key_id`.